Dmitri, a QA tester at a travel booking startup, hears that his team has picked a tool for checking prompt quality. He has never used it and asks whether Anthropic has any teaching material on it.

The tool is promptfoo, and five of the nine lessons in Anthropic's prompt evaluations course are about it. The course is in the `prompt_evaluations` folder of the anthropics/courses GitHub repository, and its titles shorten "evaluations" to "evals". The promptfoo lessons are numbers 5 to 9:

- Lesson 5: "Promptfoo for evals: an introduction"
- Lesson 6: "Writing classification evals with promptfoo"
- Lesson 7: "Custom graders with promptfoo"
- Lesson 8: "Model-graded evals with promptfoo"
- Lesson 9: "Custom model-graded evals with promptfoo"

Although lesson 5 is where promptfoo is introduced, Anthropic recommends beginning the course at lesson 1, "Evaluations 101", because each lesson builds on key concepts taught in previous ones.